An IT administrator rolls out Claude Code to a company's engineering laptops and wants the sandbox on, with no way for Claude to rerun blocked commands outside it. Asking each developer to change their own settings hasn't held up.

Managed settings, the settings an organization deploys, are the place for this. She turns on strict sandbox mode in `managed-settings.json`:

```json
{
  "sandbox": {
    "enabled": true,
    "allowUnsandboxedCommands": false
  }
}
```

`enabled` switches the sandbox on, and `allowUnsandboxedCommands` set to `false` makes Claude Code ignore the `dangerouslyDisableSandbox` retry parameter. A managed `false` also overrides a project's `true`. One side effect matters for her iOS team: with both keys set this way in managed settings, Claude's iOS Simulator tools can be off on Claude Desktop v5.1231.0 or later. Commands matching `sandbox.excludedCommands` can still run unsandboxed.